**Q: New admin here. How do I make Claude quieter in one Slack channel, or more eager on one topic?**

With Claude Tag, Anthropic's product for adding Claude to Slack, you can steer response behavior in plain language. To quiet it down, you could say, "Never respond here unless someone tags you." To invite it into a topic, you could say, "Feel free to jump in on anything about the deploy pipeline." Both are Anthropic's own examples from August 13, 2026. There is also a setting called "Respond automatically." Switch it off and Claude speaks in the channel only when someone tags it. Any member can switch that setting off.